**Who actually qualifies for the data retention exemption, and what does it leave out?**

It is for organizations that have Legacy zero data retention (Legacy ZDR) already. Covered Models are the Claude models that require data retention, and the exemption lets such an organization use the supported ones under Legacy ZDR. Three limits apply. First, it never enables Legacy ZDR, so an organization without Legacy ZDR gets nothing from it. Second, it reaches only organizations that are for internal use and that don't have HIPAA readiness turned on. Third, an exemption that comes from the Enterprise Frontier Safeguards (EFS, in beta) application doesn't extend to Cyber Verification Program requests, even though EFS itself can be combined with that program.